Sofía, who maintains an open-source plotting library, tries to delete a finished background session in Claude Code, and the row won't go away. A message appears in place of the deletion.

Claude Code can refuse to delete a background session, and one cause is that the session's worktree (the separate git checkout where Claude made its edits) contains commits that haven't been pushed. If Sofía wants those commits, she should push them first and delete the session afterward, either with `Ctrl+X` twice in agent view (the research-preview screen opened by `claude agents`) or with `claude rm <id>`.

Unpushed commits are only one possible reason. Whenever Claude Code declines a deletion on account of the worktree, the message it displays tells her what to do, and she should follow it.